**Having Claude review the output of a bundled linter**

To get Claude to suggest fixes from a linter shipped inside a Claude Code plugin, the command has to run that Node script and then hand its results to Claude. Node execution is permitted by `Bash(node:*)` in the `allowed-tools` frontmatter field, and the script is located with `${CLAUDE_PLUGIN_ROOT}`, the plugin's absolute path, while `$1` passes along the user's first argument.

```markdown
allowed-tools: Bash(node:*)
```

```markdown
Lint results: !`node ${CLAUDE_PLUGIN_ROOT}/bin/lint.js $1`
```

The plugin-dev plugin's command-development reference lists this under the name "Executing Plugin Scripts".